Site reliability engineer Chinwe switched Claude Code to auto mode so that a classifier would review actions in her place. She is still asked about every shell command, although her sandbox is on and `sandbox.autoAllowBashIfSandboxed` is `true`.

An older line in her settings is responsible: a bare `Bash` ask rule. In auto mode on Claude Code v2.1.345 or later, `sandbox.autoAllowBashIfSandboxed` approves no commands, so the sandbox no longer stands in for that rule and it applies to every Bash command.

To hand the decisions to the classifier, Chinwe can delete the rule or narrow it to the specific commands she wants to confirm herself. Replacing `Bash` with this rule keeps a prompt on pushes:

```text
Bash(git push *)
```

Bash commands that the narrower rule doesn't match are no longer caught by it, which lets the classifier decide on them.